**Q: I interrupted my Claude Managed Agents session by accident. Is there some resume event to get the workflow runs going again, or do they pick up on their own?**

Send an ordinary `user.message` asking the agent to continue its runs:

```text
Continue your workflow runs.
```

In Managed Agents (beta), the `user.interrupt` stopped the agent's turn without ending any run, but the runs might wait for this message before they resume, so don't count on them restarting unprompted.

Check the session's state before sending. If it is `idle` with `budget_reached`, raise or remove the budget first. If it is `idle` with `requires_action`, answer the waiting tool calls first, or the message returns 400 (with async tools, it's usually accepted).